`ttl`, short for time to live, is an optional addition to the prompt cache marker in the Anthropic Ruby SDK. Set to the string `"1h"` next to `type: "ephemeral"`, it gives the Claude API cache entry a lifetime of 1 hour. The example applies it to a system prompt block sent to Claude Opus 5.6.

```ruby
client.messages.create(
  model: :"claude-opus-5-6",
  max_tokens: 16000,
  system_: [
    { type: "text", text: handbook, cache_control: { type: "ephemeral", ttl: "1h" } }
  ],
  messages: [{ role: "user", content: "What is the vacation policy?" }]
)
```